The SketchUp connector for Claude accepts more than one kind of input. After the connector has been set up, a user can ask Claude to create a SketchUp model from text prompts, from images or from other inputs. The Trimble SketchUp listing in the Claude marketplace names text prompts and images explicitly and covers the rest with the phrase "other inputs."